# What a rejection does on prompt-submission and batch events

Elias runs a small agency and wants vague requests to Claude Code stopped before Claude spends effort on them. He set up a check on submitted prompts and is unsure whether a rejection goes to Claude as feedback or simply halts things.

His check is a prompt-based hook (`type: "prompt"`): Claude Code sends his instructions and the hook's input data to a Claude model, which answers `"ok": true` or `"ok": false` in JSON. The effect of `"ok": false` depends on the event. On `UserPromptSubmit`, `UserPromptExpansion` and `PostToolBatch`, the turn ends and the model's `reason` is displayed in the chat as a warning line.

That differs from `Stop` and `SubagentStop`, where the `reason` normally goes back to Claude so it keeps working. For Elias, the person at the keyboard reads the warning and can rewrite the request.